**Q: The Terraform apply for my Claude apps gateway on AWS finished. Can developers just use the load balancer's amazonaws.com address?**

No, because the ALB's own `*.elb.amazonaws.com` name can't carry your ACM certificate. With the module in `examples/gateway/aws/terraform` (anthropics/claude-code), you give developers a privately resolvable name of your own. Read the two outputs:

```bash
terraform output alb_dns_name
terraform output alb_zone_id
```

Then, in a Route 53 private hosted zone, create an alias that points the host from `public_url` in `gateway.yaml` at the ALB using those values. `public_url` is the internal gateway hostname you chose up front, and the ACM certificate for it is the one the ALB's HTTPS listener serves.